Allow network egress is a Claude Enterprise setting found in Organization settings under Capabilities > Code execution. It is off by default for Enterprise. It is the setting a helpdesk checks when Claude can't reach a website during a task in unified Claude, the experience that merges chat and Cowork. Network egress is also among the items admins review in the check-settings stage of a rollout.